**Q: Is the GitHub repository configured on the agent or on the environment in Claude Managed Agents? I looked at both builders in Java.**

Look at the session instead. A repository is mounted as a session resource, so you attach it while creating the session: call `.addResource(...)` on `SessionCreateParams.builder()` and hand it a `BetaManagedAgentsGitHubRepositoryResourceParams`. The agent has to exist before you create the session.

```java
var session = client.beta().sessions().create(SessionCreateParams.builder()
    .agent(agent.id())
    .environmentId(environment.id())
    .asyncTools(BetaManagedAgentsSessionAsyncToolsEnabledParams.builder().build())
    .addVaultId(vault.id())
    .addResource(BetaManagedAgentsGitHubRepositoryResourceParams.builder()
        .url("https://github.com/acme/billing")
        .mountPath("/workspace/billing")
        .authorizationToken("ghp_your_github_token")
        .build())
    .build());
```

The session then has the repository's files at `/workspace/billing`. The vault in this beta call holds the GitHub MCP credential.